The "Share" button on a Claude artifact is also where you stop sharing it. Open the artifact, click "Share," and under Who has access choose "Only you" on Pro, Max, and Ultra plans or "Only people invited" on Team and Enterprise plans. To drop one person you added, open their access level and select "Remove." Owners on Team and Enterprise plans can also remove outside access to individual artifacts. Sharing settings can be changed in Claude on the web or Claude Desktop, not in Claude for iOS or Claude for Android.